**Review comments on a draft IT announcement for Claude for M365**

> *Draft line 1: "Claude for M365 is a new standalone app for office work."*

Please reword. Claude for M365 consists of Claude-powered add-ins, and they operate within Microsoft 365 apps that people already open: Excel, PowerPoint, Word, and Outlook.

> *Draft line 2: "It also covers the marketing team's Google Sheets and Google Slides."*

This mixes up two things. Claude for M365 is for the four Microsoft apps. Claude in Google Docs, Google Sheets, and Google Slides is treated separately, so point the marketing team to the support article titled "Use Claude in Google Docs, Sheets, and Slides".

> *Draft line 3: "Since these are Microsoft apps, Microsoft Foundry is the only third-party platform we can connect through."*

Microsoft Foundry is one choice out of four. An enterprise admin can also connect Claude for M365 through Amazon Bedrock, through Google Cloud Vertex AI, or through an LLM gateway. Note that Google Cloud Vertex AI here is a platform the Microsoft add-ins connect through, which is a different matter from using Claude inside Google's document apps.

**Suggested replacement text:** "Claude for M365 adds Claude to Excel, PowerPoint, Word, and Outlook as add-ins. Google Docs, Sheets, and Slides are covered separately. For third-party platform access, admins can use Amazon Bedrock, Google Cloud Vertex AI, Microsoft Foundry, or an LLM gateway."